**`allowManagedHooksOnly` and `plugin@marketplace` matching**

Under the Claude Code managed setting `allowManagedHooksOnly`, hooks from a plugin run when managed settings force-enable that plugin through `enabledPlugins`. Claude Code compares the full `plugin@marketplace` ID, not the plugin name alone, so a plugin with an identical name from a different marketplace remains blocked. This matching lets an organization ship vetted hooks through its own marketplace and block everything else. One more condition applies to mods, which are plugins whose code registers hooks: a mod in a force-enabled plugin loads only when it counts as the organization's mod.